The Commit Commands plugin, which automates committing, pushing and creating pull requests in git, appears in the Claude marketplace on claude.com. Its listing there showed an install count of 171,244. The plugin offers the commands `/commit`, `/commit-push-pr` and `/clean_gone`.